A coding agent working on a Runway integration may need to know which models a project can use, what input limits those models have and what they cost. It may also need to manage live-avatar resources or Model Router configurations, look at recorded task-routing decisions, or read whatever error details are available for a task. These abilities come from a connection to the developer's Runway Dev account, made by the Runway Dev MCP in the Runway Dev plugin on the Claude marketplace.